Twice a year, Ingrid reopens review season at a regional credit union. Twice a year she also re-explains everything to Claude from scratch, pointing it at the framework again and pasting in notes she kept about how the last round went.

Because she administers the cycle each half, a project in Claude Cowork suits her better. She first gathers the performance framework, rating definitions, review template and manager cycle instructions in one working folder on her machine, such as `People/perf-cycle`, and gives Claude access to it in the Claude desktop app. Then she creates a project from that folder. The project keeps the framework, instructions and memory attached, so they are in place when she returns to work on her `/manager-review` skill, the reusable review process her managers run.